A backend developer named Tomasz is starting an internal dashboard from scratch to show how much each colleague uses Claude. He found an older script in the company repository that calls `GET /v1/organizations/analytics/user_usage_report` on the Claude API, and he plans to copy it.

He should build on a different endpoint. Get Per-User Token Usage, the endpoint in that script, is one of the legacy Claude Enterprise usage and cost reports. For new integrations, the endpoint to call is in the Usage and Cost Analytics API:

```http
GET /v1/organizations/analytics/usage
```

The legacy endpoint ranks users by token usage for organizations on a Claude Enterprise plan and needs an API key with the `read:analytics` scope. If the team also wants to move the old script over, Anthropic has a guide titled "Migrate from the Claude Enterprise usage and cost reports."